**Q: Exact commands to point Claude Code at an LLM gateway? I need both zsh and PowerShell.**

Set two variables: the base URL of the gateway (your organization's proxy to the model provider) and your credential. In Bash or Zsh:

```bash
export ANTHROPIC_BASE_URL=https://llm-gateway.example.com
export ANTHROPIC_AUTH_TOKEN=sk-gateway-key
```

In PowerShell:

```powershell
$env:ANTHROPIC_BASE_URL = "https://llm-gateway.example.com"
$env:ANTHROPIC_AUTH_TOKEN = "sk-gateway-key"
```

The URL and key above are placeholders, so replace them with what your gateway team issued. If the team called your credential an "API key" or mentioned "x-api-key", write `ANTHROPIC_API_KEY` in place of `ANTHROPIC_AUTH_TOKEN`. These values reach only the current terminal session and the programs you start from it.